`FileParam::fromString($content, 'name.txt', contentType: 'text/plain')` builds an upload value out of data a PHP program already has in memory. Its first argument is the content, its second is a filename, and `contentType:` gives the media type. The result is passed as `file:` to `$client->files->upload()`, the Claude Files API upload method in Anthropic PHP SDK 0.43.0 or later, which needs no beta header.

```php
use Anthropic\Core\FileParam;

$file = $client->files->upload(
    file: FileParam::fromString($content, 'name.txt', contentType: 'text/plain'),
);
```